# Troubleshooting checklist: credentials and workspace for Create Session on AWS and Google Cloud

Use this list when a `POST /v1/sessions` request to Claude Managed Agents (beta) through a cloud platform does not go through and you suspect that settings from one platform were copied to another.

**On Claude Platform on AWS**

- *Is the signing service name right?* SigV4 is the AWS request-signing scheme, and for this endpoint the service to sign for is `aws-external-anthropic`. The curl option should read:

  ```bash
  --aws-sigv4 "aws:amz:$AWS_REGION:aws-external-anthropic"
  ```

- *Is the session token being sent?* The working example passes three credential values. The access key ID and secret access key go to `--user`, while the session token has a header of its own:

  ```bash
  --user "$AWS_ACCESS_KEY_ID:$AWS_SECRET_ACCESS_KEY" \
  -H "x-amz-security-token: $AWS_SESSION_TOKEN"
  ```

- *Are the region and workspace in their places?* The region belongs in the hostname, `aws-external-anthropic.$AWS_REGION.api.aws`, and the workspace ID in the `anthropic-workspace-id` header.

**On Google Cloud (Anthropic managed)**

- *What does the bearer header contain?* It should hold a Google Cloud access token, not an Anthropic API key. This is easy to overlook because calls to `https://api.anthropic.com` also use `Authorization: Bearer`. The correct form is:

  ```bash
  -H "Authorization: Bearer $(gcloud auth application-default print-access-token)"
  ```

- *Is the workspace in the URL?* The Google Cloud example sends no `anthropic-workspace-id` header. Its path carries the project ID, the `global` location and the workspace ID, as in `/v1/projects/$ANTHROPIC_GOOGLE_CLOUD_PROJECT/locations/global/workspaces/$ANTHROPIC_GOOGLE_CLOUD_WORKSPACE_ID/invoke/v1/sessions` on the host `claude.googleapis.com`.